**Single use links and shares in Zoom Scheduler**

Creating shares in the Zoom Scheduler API is done with a POST request to `/scheduler/shares`; this operation sits under the shares tag and has the ID `create_shares`. For a single use link, the request is a POST to `/scheduler/schedules/single_use_link`. Although that path begins with `/scheduler/schedules`, the Zoom plugin's inventory places it under the scheduling links tag, with the operation ID `single_use_link`.